**Turning effort all the way up for a hard migration**

A backend developer faces a tangled database migration that touches dozens of services. She wants Claude Code in Claude Desktop to work at its maximum effort for this session, and she would like one control that does it.

Ultracode is that control. Claude Desktop v1.11187.4 (2026-06-05) added it to the effort slider in Code, the slider that sets a session's effort level. Choosing Ultracode does two things together:

- It selects the highest effort level.
- It turns on dynamic workflows for the session.

She opens her Code session and moves the effort slider to Ultracode before describing the migration. She should keep in mind that the setting is more than a top notch on the scale, because dynamic workflows are switched on for that session along with the highest effort.